**Our integration tests only pass on a build machine we maintain ourselves. Is there a way to have a Claude Managed Agent run its shell commands there?**

Yes. Create the Managed Agents environment with `config.type: "self_hosted"`. With the alternative, `config.type: "cloud"`, Anthropic runs the container; with `self_hosted`, bash commands, file operations and code execute in a container on infrastructure you control. The sandbox's filesystem contents and its network egress stay in your environment.

Two limits apply. Tool inputs and outputs, such as the test command and the log it prints, still flow to Anthropic's control plane so the model can read the results. The `web_search` and `web_fetch` tools also keep running on Anthropic's servers, as they do for cloud environments.